A home pest-control advice app wraps each Claude call in a hand-written loop that spots a declined answer and resends the question to a second model. The developer would like to delete that loop.

Server-side fallback moves the retry into the API. It is in beta on the Claude API and on Claude Models on Google Cloud (Anthropic managed). The app calls `beta/messages/create` with the beta header `server-side-fallback-2026-07-01` and adds the `fallbacks` field to the request body:

```json
{ "fallbacks": "default" }
```

Both pieces are needed. Sending the header without `fallbacks` has no effect, and such a request never moves to another model. The trigger is also narrow: a refusal from a safety classifier is the only event that starts a fallback, so the app keeps its own handling for every other kind of failure.